Before editing a plugin's MCP configuration, Claude has to find the right file, since the location is not always the same. The place to look first is `plugin.json`, which may name a custom location. When it names none, the config is the `.mcp.json` file at the root of the plugin. This lookup order is given by cowork-plugin-customizer, Anthropic's skill for tailoring plugins to an organization, found in the knowledge-work-plugins repository.